`agentpolicy collect-audit` is a command in the openshell-policy reference implementation, in the anthropics/claude-quickstarts repository, that gathers audit evidence. It takes that evidence from the NVIDIA OpenShell gateway's log stream. This is a workaround: on OpenShell 0.1.2 under the docker driver, the OCSF JSON audit file that OpenShell's docs describe was never written, so the project had no structured trail to read and parses evidence from text instead.